**Where MCP `configs` entries part from the built-in toolset**

`configs` entries on an `mcp_toolset` adjust individual Model Context Protocol (MCP) tools in Claude Managed Agents (beta), and they differ from entries of the built-in agent toolset in two ways. They take no `type` field. The web settings available on the `web_search` and `web_fetch` tools also do not apply to MCP tools. An MCP entry is limited to `name`, `enabled`, and `permission_policy`, as in `{ "name": "get_issue", "enabled": true }`.